Saving users time on admin and finance tasks was one goal of Qonto's AI Lab, and turning their Qonto data into insight was the other. Anthropic's case study explains that each was given to its own agent, living in the Qonto app and running on Claude. The time-saving goal produced the operator agent. The insight goal, met by answering questions about a customer's past and present transactions, produced the analyst agent.